**Deployment, run, session: three objects behind one scheduled job**

Scheduled work in Claude Managed Agents (beta header `managed-agents-2026-04-01`) involves three objects, and each has its own lifetime.

The *deployment* (`depl_` prefix) is the standing configuration: an agent, an environment, a cron schedule and the events that start each firing.

The *deployment run* (`drun_` prefix) is the record of one trigger attempt. The platform writes it every time the deployment tries to fire, including attempts that never produce a session. A history made only of sessions would have gaps where creation was refused, so runs give failures an audit trail that is independent of the session lifecycle.

The *session* is where the agent does the work. A run links to it through `session_id` when creation succeeded, and from that point the session is followed like any other, through its event stream or through webhooks. When creation was rejected, `session_id` is `null` and the run's `error.type` names the reason.

The boundary between deployment and session matters in two practical ways. First, a deployment's `budget` cap is copied onto the session at the moment of firing. Later edits to the deployment reach only future sessions, and a session that is already running keeps its cap unless it is changed by its own session update.

Second, the session begins with no client connected. If a tool call pauses for approval, nothing is there to respond, and the wait has no end unless a handler for the `session.status_idled` webhook answers the call. Deployments created with `async_tools` set to `{"type": "enabled"}` need one more measure: that webhook might not fire for such a call, so the application should also list the events of sessions that are `running`.